**Archive or delete: tidying up Claude Managed Agents resources**

After a memory experiment, two different verbs apply. Sessions, agents and environments were archived in the Claude Cookbook memory guide published April 24, 2026, whereas memory stores were deleted, a shared catalog store included. Archiving came only after every session had gone idle, and any seeding of a store had to happen before its deletion. These Claude Managed Agents calls are in public beta, and the Anthropic Python SDK names them as follows:

```python
from utilities import wait_for_idle_status  # notebook helper

wait_for_idle_status(client, session.id)
client.beta.sessions.archive(session.id)
client.beta.memory_stores.delete(store.id)
client.beta.memory_stores.delete(catalog.id)
client.beta.agents.archive(agent.id)
client.beta.environments.archive(environment.id)
```